**Briefing for Embedders: Literal Path Entries in the srt Library**

Programs that embed Anthropic Sandbox Runtime (srt) as a library must handle two entry forms in the four filesystem lists of `SandboxRuntimeConfig` (`denyRead`, `allowRead`, `allowWrite`, `denyWrite`). Those lists are of type `FilesystemPathEntry[]`, which is:

```ts
(string | { path: string; literal: true })[]
```

The object is a marked entry, which names a path and is never a glob pattern. All four lists take it, `credentials.files` does not, and an object without `"literal": true` or with any other key is rejected. `getConfig()` gives entries back in the form they were given.

**What the compiler catches.** Code that reads an entry as a string stops compiling. This expression yields the path:

```ts
typeof entry === 'string' ? entry : entry.path
```

**Three changes the compiler misses.**

1. Joining a list into text prints `[object Object]` for a marked entry.
2. `getFsReadConfig()` and `getFsWriteConfig()` carry marked entries in `literalDenyOnly`, `literalAllowWithinDeny`, `literalAllowOnly` and `literalDenyWithinAllow`. Each may be absent when it has no entries. Hand those objects on whole instead of rebuilding them from `denyOnly` and `allowOnly`. For every path the command may write, call `writeRootsOf(getFsWriteConfig())`.
3. An empty `denyOnly` no longer means that nothing is read-denied.

**What the helper functions expect.** `getDefaultWritePaths()` and `expandWindowsFsPaths()` take the lists as configured. `wrapCommandWithSandboxLinux()` differs: like bubblewrap, the Linux sandboxing primitive srt uses, it takes every path it is handed for a name. It skips a string in `allowOnly` that has `*`, `?`, `[` or `]` unless srt's existence rule makes that string the name of a path.